**Q: I've been poking around the Slack plugin and I'm curious what I'd actually get back from `find-discussions`. Is it a pile of raw messages in date order, or something tidier?**

The command asks for something tidier. In the partner-built Slack plugin from Anthropic's knowledge-work-plugins repository, `find-discussions` instructs Claude to present its results organized by relevance to your topic. Each discussion that Claude finds is supposed to come with four details:

- the name of the channel
- who started the discussion
- a brief summary of the conversation
- the date

The date is shown for every entry, but relevance is what organizes the list, and each conversation is condensed into a short summary.